A consultant's skill produced an output that lost a side-by-side judgment. She wants to know whether the substance was weak or the presentation, since the fixes differ.

The `rubric` object in `comparison.json` separates the two. That file comes from the blind comparator of the skill-creator skill in Anthropic's claude-plugins-official repository, and it scores outputs A and B alike. `content` covers `correctness`, `completeness` and `accuracy`, while `structure` covers `organization`, `formatting` and `usability`. Each output also gets a `content_score`, a `structure_score` and an `overall_score`. The schema's example scores the losing output this way:

```json
"B": {
  "content": {"correctness": 3, "completeness": 2, "accuracy": 3},
  "structure": {"organization": 3, "formatting": 2, "usability": 3},
  "content_score": 2.7,
  "structure_score": 2.7,
  "overall_score": 5.4
}
```

Scores like these would point her to `completeness` and `formatting`, the two lowest marks.